Consider a team that records Claude Haiku 5.5 chats under one account and later resumes them under another, with a fallback that can hand a chat to a different model. Two things matter here. The fallback should pass along the entire history, and the team should expect that certain model switches discard the reasoning. For the saved chats, each one belongs with its original account: Messages API code replays it through the account that produced it.